**Train went up, test stayed flat**

When rounds of changes to a Claude-powered app lift the score on the cases being read (train) but leave the held-out cases (test) unmoved, check how train was picked. This pattern is the signature of a train slice selected for low baseline scores. Two effects produce it. The fixes target the pathological tail, because the analyzer proposing them saw nothing else, and the worst scorers drift back toward the mean on a re-run anyway. A random draw stratified by each case's first tag, `tags[0]`, avoids the problem.